**Q: In the Research Desk workshop, the head of research called its dispatch tool and never replied. I think it's waiting on my own server, which crashed. Is that plausible?**

Yes. In Anthropic's Research Desk workshop (`anthropics/cwc-workshops`, built on Claude Managed Agents), the orchestrator inside the app's server is what answers the head agent's `dispatch_analysts` tool calls. Until it sends back a `user.custom_tool_result`, the head's session sits idle at `requires_action`.

Two conditions must hold: `TODO(workshop-7)` in `src/lib/orchestrator.ts` has to be implemented, and the dev server has to have stayed up. After a crash, start it again with `npm run dev`; restarting the server re-checks for unanswered dispatches.